Nobody is at a keyboard when the scheduled research agent of a weather-forecasting app wakes up, so its developer wonders who tells it to begin. His first idea was to append "start now" to the agent's standing instructions.

Claude Managed Agents has a separate place for that opening request: the `initial_events` list in the deployment, the YAML file that defines how a run happens. The Field monitor quickstart fills it like this:

```yaml
initial_events:
  - type: user.message
    content:
      - type: text
        text: |-
          Run your scan for the past 7 days and write this week's digest.
```

The entry is a `user.message` event. Its `content` is a list rather than a bare string, and the list holds one `text` block with the kickoff sentence. The standing instructions stay in `agent.md`, and he edits this block whenever the kickoff wording needs to change.